The "who to follow" delta is a list that the Field monitor agent in Claude Managed Agents produces separately from its themed clusters. It names the people whose posts drove the most discussion during the lookback window, judged by HN points, citations and RT velocity. After this fourth step, the fifth and last step of the instructions has the agent write a dated digest page to Notion under the team's field-watch database.